**How does Claude know my encoded string is a PNG?**

*Encoded an image. It's now a wall of characters. Where do I say what format it is?*

In `media_type`, one of three keys that make up a base64 image source in the Claude API. `"type"` is set to `"base64"`, `"media_type"` names the format (for example `"image/png"`), and `"data"` holds the base64-encoded string. In Python, the `source` object of the `image` block looks like this:

```python
source = {
    "type": "base64",
    "media_type": "image/png",
    "data": "iVBORw0KGgoAAAANSUhEUgAAAAEAAAABCAIAAACQd1PeAAAADElEQVR4nGP4z8AAAAMBAQDJ/pLvAAAAAElFTkSuQmCC",
}
```

The encoded image travels inside the request body itself, so there is no separate upload step. This is also the only kind of image source available on Amazon Bedrock and Claude Models on Google Cloud (Google managed).